Margins of 16% and 17% separated two models on a pair of code security tests. The 16% gap was in detecting false positives among security findings, and the 17% gap was in component tagging. GPT-4o, until then the top performer, was the model that fell behind, and Claude was the one ahead. Anthropic's case study reports these results from Semgrep, which counts the two tests among its most important evaluations; Claude 3.7 Sonnet is the only Claude version the study names.